A music teacher is about to buy a digital piano for his studio. His questions are ordinary ones: is it on sale, is there a coupon, can he get it cheaper? He wonders whether any add-on for Claude is meant for questions like these.

The Paybooc plugin in the Claude marketplace names them directly. According to its listing, Paybooc is for use when someone is shopping for a product and asks about the lowest price, current price, price comparisons, value for money, discounts, sales, hot deals, coupons, cashback or rewards, or how to buy it cheaper.

The teacher's questions about sales, coupons and buying cheaper all fall inside that list. Paybooc responds with Paybooc Shopping Rewards links to partner online stores and each store's reward rate. The listing also states that the plugin does not look up prices itself.